# Where new code goes in the Anthropic C# SDK: a decision guide

The `CLAUDE.md` file in the `anthropics/anthropic-sdk-csharp` repository tells contributors how the official C#/.NET SDK for the Claude API is laid out. Five questions settle where a new type lives and what it is called.

**Is it a helper that users will import?** `Anthropic.Helpers` is the curated helper surface. It has public sub-namespaces, for example `Anthropic.Helpers.Beta`, which holds the tool runner. Because users import this namespace, new internal plumbing shouldn't be added directly to it.

**Is it internal and used across features?** Cross-cutting internals go in `Anthropic.Core`, which is both a namespace and the directory `src/Anthropic/Core/`. The precedents are `JsonNodes`, `LazySseBody` and `StreamedToolInput`.

**Is it internal and used by one feature?** Put it in an internal sub-folder and sub-namespace next to that feature, as `Helpers/Fallbacks/*` does.

**Is it a public type in a namespace the SDK doesn't own?** In practice that namespace is `Microsoft.Extensions.AI`, abbreviated MEAI. Such a type carries an `Anthropic` prefix, so that it can't collide with a type the namespace's owner adds later. `NamingConventionTest` enforces the rule. `AIContentCacheExtensions` is exempt, because it predates the convention.

**Does it work over beta-only types?** The `Beta` prefix mirrors the split in the API. The beta surface consists of the `client.Beta.*` services and the `Anthropic.Models.Beta.*` namespaces, and a public helper over beta-only types is named `Beta*`.